Teams that succeed in modernizing their code tend to change three connected things: the structure of their systems, the technologies running underneath, and the way people work with them. The first change is called architecture transformation, the second technology stack modernization, and the third development practice evolution. Together they form "the three pillars of code modernization" in the Code Modernization Playbook, the Anthropic guide that reports this pattern.